The beta organization Users API on the Claude platform is a group of five endpoints rooted at `/v1/organizations/users`. Their names are List Users, Get User, Update User, Remove User and Sign Out User. List Users addresses the collection itself, while the other four take a `user_id` in the path and act on one member.

```
GET    /v1/organizations/users
GET    /v1/organizations/users/{user_id}
POST   /v1/organizations/users/{user_id}
DELETE /v1/organizations/users/{user_id}
POST   /v1/organizations/users/{user_id}/sign_out
```